**We have a few plugin marketplaces. Can I look at the contents of just one?**

Pass the `marketplace_id` query parameter to the Claude API's List Plugins endpoint, `GET /v1/organizations/plugins`. Its value is the marketplace's ID, which starts with `marketplace_`, and the response then contains only Plugins from that plugin marketplace.

```bash
curl "https://api.anthropic.com/v1/organizations/plugins?marketplace_id=marketplace_01HxQ3v9KpZ2mTn8RwLc4Ys7" \
    -H 'anthropic-version: 2026-10-21' \
    -H "Authorization: Bearer $ANTHROPIC_API_KEY"
```

The parameter is optional. Leave it out and the endpoint covers the organization's own marketplaces along with members' personal ones. Only Claude Enterprise organizations can use the Plugins API; Claude Platform (Claude Console) organizations and organizations with HIPAA readiness enabled cannot.